**What success from an `ant` command does not prove**

Success from the `ant` CLI (Anthropic's command-line client for the Claude API) shows that a request went through, not that its stdin body was part of it. `ant` checks stdin once and waits at most 10 ms. If the body is missed and no required field is missing, the request is sent without it, silently. In this example using the beta agents resource, the flags give a name and a model, while the piped fields may never be read:

```sh
python3 gen.py | ant beta:agents create --name "My Agent" --model '{id: claude-sonnet-5-6}'
```

Use a heredoc, a here-string or `< file` instead.